Three optional details can enrich a Claude Code review finding, each needing a minimum version. Classifying its type with a kebab-case slug (`category`) works from v2.1.199. Adding a label of 60 characters or fewer for compact display (`short_summary`) works from v2.1.212. Rating it `"important"`, `"pre_existing"` or `"nit"` (`severity`) works from v2.1.328.

```typescript
const extras = {
  category: "test-coverage",
  short_summary: "No test for empty input",
  severity: "nit",
};
```

All three go on entries of the `findings` array in the TypeScript Agent SDK's `ReportFindingsInput`, used by the `ReportFindings` tool.